When someone leaves a team, cutting their Google Cloud access may seem enough to end the scheduled agent runs they set up. On Claude Models on Google Cloud (Anthropic managed), the Anthropic-operated Claude API reached through a Google Cloud project, those runs keep firing, as nothing re-verifies the creator's access per run. Offboarding should therefore include finding each Managed Agents deployment the person created and, where it ought to stop, pausing or archiving it.